**The `advisor-tool-2026-03-01` beta**

`advisor-tool-2026-03-01` is the beta identifier that enables the advisor tool, a server-side tool of the Claude API through which the model handling a request (the executor) consults another model (the advisor). In the Python SDK, the request goes through the beta messages client and lists the identifier in `betas`:

```python
response = client.beta.messages.create(
    ...,
    betas=["advisor-tool-2026-03-01"],
)
```

The same opt-in can be expressed as an HTTP header:

```
anthropic-beta: advisor-tool-2026-03-01
```